# The no-connection time limit in Claude Desktop SSH remote sessions

A Claude Desktop SSH remote session involves two kinds of process on the host: a remote server, which Claude Desktop connects to, and Claude Code engines, which do Claude's work. Both keep running when the app disconnects, but not forever. On a Linux or macOS host, the remote server and its engines stop once 30 days pass with no connection from Claude Desktop (version 1.52386.0 or later). Linux hosts also accept a shorter limit, set by an administrator, that covers every SSH user. Each device that connects needs Claude Desktop 6.6395.0 or later for the shorter limit.

Reaching the limit stops the remote server, which ends its engines and nearly all of what they started. A `tmux` server or a `nohup` job that an engine launched is ended along with it. Two things are outside the limit's reach: Claude Desktop's terminal tabs, and whatever the user started from a login outside Claude Desktop.

The limit is not a security boundary. A program running under the SSH user's account can outlast it. An administrator who wants to bound how long the credential on the host is useful should choose a credential that expires.

Enforcement also depends on the remote server staying alive. If it is killed outright, as when the host runs out of memory, it applies no limit from that point. An idle engine under it exits within seconds, while an engine that is partway through a turn (Claude's work until it finishes responding) runs until that turn ends.